**Forum thread: "Effort or `budget_tokens` on Claude Opus 4.5?"**

**Question.** Our service calls Claude Opus 4.5 through the Claude Messages API. I see an effort parameter, a thinking token budget called `budget_tokens`, and something named `adaptive`. Which one do I use? Can I just set effort to `adaptive` and let the model work it out?

**Accepted answer.** Use the first two together, and keep `adaptive` out of the effort field.

Start by separating the controls. Whether Claude writes thinking blocks before its answer is the job of the `thinking` parameter. How much work Claude invests in the response overall is the job of `effort`, which the Messages API takes in `output_config.effort`. Effort applies in both cases, thinking or no thinking.

As for `adaptive`, it is the name of a thinking mode, the one in which Claude determines when to think and how much. It is not an effort level, so don't pass it as one on any model.

Claude Opus 4.5 is an extended-thinking-only model, and among those it is the only one that supports effort. The two settings work alongside each other, in this order:

1. Choose the effort level that suits the task.
2. Size `budget_tokens` according to how much reasoning depth the task calls for.

**Follow-up comment.** Keep the model's status in mind while you tune it. Claude Opus 4.5 is deprecated on Anthropic-operated platforms, so look up its retirement date and recommended replacement. If you reach it through a partner-operated platform, that partner sets its own retirement schedule.